The `anthropic-version` header is an optional string on the Validate External Key endpoint of the Claude API's beta organization API, which checks an external key config against the customer's KMS. Although it is not required, the curl examples for this endpoint include it, both for `api.anthropic.com` and for Google Cloud (Anthropic managed), with this value:

```bash
-H 'anthropic-version: 2026-10-21'
```